An encounter generator for tabletop role-playing games asks the Claude API for monster stat blocks in a fixed structure. Suppose a test run yields three kinds of zero: badly balanced monsters, declined requests, and responses that end in a `schema_enforcement_failed` stop from which the app does not recover. The developer is tempted to log the last two kinds as errors and drop them.

In an eval, both are graded outcomes rather than errors. Refusals get recorded as their own metric, so zeros from declining are never summed with zeros from doing the task poorly. An unrecovered `schema_enforcement_failed` stop receives the same treatment.

One further rule covers that stop: its partial output never earns a pass. Even if the fragment contains a sensible monster name and hit points, the grader must not accept it.